A freelance web developer, Jonas, wants Claude Sonnet 4.6 to be the model that vets Claude's unattended commands. He would like to record the choice once in a file and stop typing it into his shell.

The reviewer in Claude Code's auto mode is called the classifier, and it defaults to Claude Sonnet 5. On Claude Code v2.1.302 or later, `CLAUDE_CODE_AUTO_MODE_MODEL` takes a full model ID to run the classifier on another model. Jonas puts it in the `env` block of `~/.claude/settings.json`:

```json
{
  "env": {
    "CLAUDE_CODE_AUTO_MODE_MODEL": "claude-sonnet-4-6"
  }
}
```

The setting isn't used in every session. If `/status` shows `Auto mode server` as `Enabled`, the server does the review, and an Anthropic-configured classifier model or a model policy that excludes Sonnet 4.6 also overrides his choice.